A page-not-found error at `platform.claude.com/data-controls/compliance` has a specific meaning: the Claude Console organization is not eligible to enable the Compliance API through self-service. The same holds when the page loads without a **Compliance API** section. An eligible standalone organization, by contrast, can serve as a test bed with no Claude Enterprise organization at all. Its organization admin follows the ordinary production enablement steps, creates a fresh Admin API key, and uses it to query the Activity Feed of organization events.